Receiver owners have their own tasks after a self-hosted Claude Managed Agents agent identity key leaks. Their MCP servers or gateways go on accepting the leaked key until the new key set reaches them. Have each owner:

1. Fetch or paste the new set now.
2. Confirm that every instance dropped the leaked key.
3. Then revoke each session or credential issued for your tokens.

On your side, check that each server logs the new key's ID as `signing_key_id`.